# Briefing: Network Requirements for the Zoom Meeting SDK on Windows

**Audience:** staff who manage firewalls and proxies for an application built on the Zoom Meeting SDK for Windows. The requirements below come from the troubleshooting guide in the Zoom plugin for Claude.

**Signs of a network problem.** The guide attributes three symptoms to the network: the authentication error `AUTHRET_NETWORKISSUE`, the meeting error `MEETING_FAIL_NETWORK_ERR`, and timeouts during initialization.

**Rules to put in place.**
- Allow outbound HTTPS on port 443 to `*.zoom.us`.
- For government use, allow outbound HTTPS on port 443 to `*.zoomgov.com`.
- Allow UDP ports 8801-8810, which carry media.
- The machine should not be behind a proxy that requires authentication, unless that proxy has been configured.

**Verification.** The `ping` commands test DNS resolution, and the `curl` commands test HTTPS connectivity.

```bash
ping zoom.us
ping us01web.zoom.us

curl https://zoom.us
curl https://us01web.zoom.us
```

**Proxies.** Where a proxy is required, developers add its settings to the `InitParam` structure, next to the web domain line `initParam.strWebDomain = L"https://zoom.us";`.

**Interpreting low-numbered meeting codes.** Tickets may quote a meeting error code, and the four lowest call for different handling. Code 0, `MEETING_SUCCESS`, means the join worked. Code 1 is `MEETING_FAIL_NETWORK_ERR`, for which the guide says to check the internet connection. Code 2, `MEETING_FAIL_RECONNECT_ERR`, means a reconnection failed, and the suggested response is to retry joining. Code 3, `MEETING_FAIL_MMR_ERR`, is a multi-media router error that the guide refers to Zoom support.